`waypoints/intervention_metadata.json` receives its last update in Step 5 of the clinical-trial-protocol skill, part of Anthropic's anthropics/healthcare repository. Existing fields stay, and the step records six completed steps, the protocol status and the path of the final file:

```json
"completed_steps": [
  "00-initialize-intervention",
  "01-research-protocols",
  "02-protocol-foundation",
  "03-protocol-intervention",
  "04-protocol-operations",
  "05-concatenate-protocol"
],
"protocol_status": "complete",
"final_protocol_file": "waypoints/protocol_complete.md"
```

The list is numbered from 00, for initializing the intervention, through 05, for the concatenation itself.